**Q: I mostly profile private targets, so I'm expecting a thinner result from S&P Global's IB/M&A tear sheet in places. Is that right? And is length checked before the document is built?**

A: Right on the first point. For private companies, the tear-sheet skill's Investment Banking / M&A reference treats the header, business overview, financials and relationships as the core and accepts that other parts may be sparse. On length, it tells Claude to estimate the page count mentally before rendering. The trigger is specific: if Business Relationships and M&A Activity together will exceed one full page, Claude is to start cutting according to the reference's cut order, the ranked list of reductions that keeps the sheet within two pages.